**Q: Shouldn't the compaction threshold sit close to Claude's 200k context limit? Summarizing any earlier seems pointless.**

Not as a starting point for item-by-item work. In the Claude Agent Python SDK, `compaction_control` enables SDK-based compaction: when token usage exceeds the threshold, the history is replaced with a summary. The Claude Cookbook tutorial published November 24, 2025 recommends starting with an aggressive threshold of 5k-10k tokens, on the condition that the workflow has clear per-item boundaries, like a queue of independent support tickets. Tasks that require extensive historical context call for higher thresholds. Treat the first value as provisional: monitor when compaction triggers, verify that quality holds and adjust. This applies to SDK-based compaction; on Opus 4.6, the tutorial recommends server-side compaction instead.